# Code Review: Redacting a Memory Version on Claude Platform on AWS

A teammate submitted this shell script to call the beta Redact a Memory Version endpoint, which redacts one entry in a memory's history:

```bash
curl https://aws-external-anthropic.$AWS_REGION.api.aws/v1/memory_stores/$MEMORY_STORE_ID/memory_versions/$MEMORY_ID/redact \
    -X POST \
    -H 'anthropic-version: 2026-10-21' \
    -H 'anthropic-beta: agent-memory-2026-07-22' \
    -H "Authorization: Bearer $ANTHROPIC_API_KEY"
```

**Wrong ID in the path.** The script passes the ID of a memory. The endpoint's two string path parameters are `memory_store_id`, the `memstore_...` ID of the store holding the version, and `memory_version_id`, the `memver_...` ID of the version being redacted.

**Wrong credentials.** The Claude Platform on AWS form of this request is signed with AWS SigV4 and sends a session token and a workspace header. The corrected call is:

```bash
curl https://aws-external-anthropic.$AWS_REGION.api.aws/v1/memory_stores/$MEMORY_STORE_ID/memory_versions/$MEMORY_VERSION_ID/redact \
    -X POST \
    -H 'anthropic-version: 2026-10-21' \
    -H 'anthropic-beta: agent-memory-2026-07-22' \
    --aws-sigv4 "aws:amz:$AWS_REGION:aws-external-anthropic" \
    --user "$AWS_ACCESS_KEY_ID:$AWS_SECRET_ACCESS_KEY" \
    -H "x-amz-security-token: $AWS_SESSION_TOKEN" \
    -H "anthropic-workspace-id: $ANTHROPIC_AWS_WORKSPACE_ID"
```

**Handling the result.** The endpoint answers with a `BetaManagedAgentsMemoryVersion` object, a history entry that records a single change and its author. Any logging added to the script should treat `created_by` and `redacted_by` as objects. In the endpoint's example response, each looks like `{"session_id": "x", "type": "session_actor"}`, while `created_at` and `redacted_at` are timestamps such as `"2019-12-27T18:11:19.117Z"`.

**Later reads.** Jobs that fetch this version afterward will succeed. They must accept `null` for `content`, `path`, `content_size_bytes` and `content_sha256`, since a redacted version is retrieved with those four fields set to `null`.